**What SEP-1330 proposed**

SEP-1330, a Model Context Protocol (MCP) proposal created on 2025-08-11, put forward two changes to MCP enum schemas, the definitions that list the values a user may choose from. First, it proposed deprecating `enumNames`, a non-standard property that supplies display names for values, in favor of patterns that comply with JSON Schema. Second, it added multi-select enum schemas next to the single-choice ones. The new schemas were validated against the JSON specification. SEP-1330 is a Final, historical record; the current MCP specification is authoritative.